A student building a lookup tool for her robotics club's manual understands that the manual's parts get stored as numbers. She can't picture how a question typed in plain English gets matched against those numbers.

In a retrieval-augmented generation (RAG) flow, the question is converted too. The user's query becomes an embedding, a list of numbers representing the text, and that embedding goes to the vector database, which holds the embeddings of the document's chunks. The database returns the stored vector closest to the query.

The Claude Academy course "Building with the Claude API" illustrates this with two-number vectors: a query embedded as "0.1, 0.89" is sent to the vector database, which returns the closest vector, "0.295, 0.955". Because the original chunk text is stored beside each vector, her tool can show the matching manual passage.